**I've been using the Arctic Frost theme from the theme-factory skill, and I assumed Silver was the main accent since it feels so wintry. Have I got that right?**

No, the primary accent color in Arctic Frost is Steel Blue, `#4a6fa5`. Silver, `#c0c0c0`, is also an accent, but its assigned role is metallic accent elements. Both assignments come from the theme's file, `skills/theme-factory/themes/arctic-frost.md`, in Anthropic's anthropics/skills GitHub repository, which labels Steel Blue "Primary accent color" and Silver "Metallic accent elements". To follow the theme as written, use `#4a6fa5` as the main accent and keep `#c0c0c0` for the metallic elements.